**Q: Do I have to choose between saved agents and on-the-fly agents depending on whether I use subagents or dynamic workflows in Claude Managed Agents?**

The two choices are independent. In Claude Managed Agents (beta), any subagent, and any agent inside a workflow run, is one of two kinds. A predefined agent is one you created beforehand and listed in the `multiagent` block. An inline agent is unsaved and gets defined at the moment work is handed out. Both kinds are valid under `subagents`, where the session's agent delegates tasks itself, and under `workflows`, where it writes a program that runs many agents in the background. That gives four combinations, all configured in a block of type `multiagent_20261001`. Amazon Bedrock doesn't offer that type; there the block takes only `coordinator`.